Accepting ES256, the algorithm Anthropic uses by default for ID tokens in the Sign in with Claude beta, takes a single property in two libraries. With NextAuth.js v4, put it inside the `client` option of the provider:

```js
client: {
  id_token_signed_response_alg: "ES256",
}
```

With `openid-client` v5, add that same entry to the metadata of the client. In both libraries the property is named `id_token_signed_response_alg`, and it changes what the library accepts, not how Anthropic signs.